At Hana's university research lab, everyone reaches AWS through IAM Identity Center in the browser. She has never set anything up on the command line, holds no access keys, and wants to try Claude Code with Amazon Bedrock on her analysis scripts.

An AWS SSO profile is the method for people who access their account through IAM Identity Center. It signs in through the browser and yields temporary credentials. Since Hana has no such profile yet, she creates one:

```bash
aws configure sso
```

The command asks for two values, her SSO start URL and her SSO region. She can ask the lab's AWS administrator for them, or look them up herself under **Access keys** in the AWS access portal. With the profile created, she signs in using `aws sso login` and sets `AWS_PROFILE` so that Claude Code uses it.